The `/ip-legal:takedown` skill, from the ip-legal plugin in Anthropic's claude-for-legal repository, calls DMCA §512(c)(3) and §512(g)(3) element-by-element statutes. The first provision is the one used for takedown notices, drafted in `--send` mode, and the second is the one used for counter-notices, drafted in `--counter` mode. By element-by-element the skill means that "every required element must be present or the notice is defective."